When the opening instruction for a Claude Managed Agents agent is known up front, a Python program can skip the second request that would otherwise deliver it. Build the instruction as a `user.message` event with a text block, then hand it to the create call through `initial_events`, next to the required agent and environment IDs.

```python
first_task = {"type": "user.message", "content": [{"type": "text", "text": "List the slowest database queries."}]}

session = client.beta.sessions.create(
    agent=AGENT_ID,
    environment_id=ENVIRONMENT_ID,
    initial_events=[first_task],
)
```